**Q: We changed the setup script on a Claude Code cloud environment, and I was hoping to pull the old version back out of the compliance activity feed. Is the script text stored in the event?**

A: No, the script itself is never recorded there. The Claude Compliance API calls the Claude Code setup script the init script, and an `environment_updated` activity from `GET /v1/compliance/activities` reports a change to it as an `init_script` entry in `updates`. That entry holds four values: `previous_size_bytes` and `current_size_bytes` for the size in bytes, and `previous_sha256` and `current_sha256` for the digests.

Each digest is the SHA-256 of the script's UTF-8 bytes, written in lowercase hex. If no script is set on one side of the change, that side's size is 0 and its digest is the digest of the empty string.